A freelance developer inherits a client's Flutter app with built-in video sessions. The client asks for the video library to be upgraded, and the freelancer has the release notes open. Can he take them at their word, or should he look at what was really delivered?

The Zoom plugin for Claude, a partner-built plugin in anthropics/knowledge-work-plugins, puts this check first. Step one of the upgrade checklist on its Version Drift page for the Flutter Zoom Video SDK reads: "Compare wrapper version metadata and changelog with actual package content."

In practice, the freelancer takes the version metadata of the Flutter wrapper and its changelog, then sets them beside the content of the package itself to see whether they agree. The plugin's page warns that the wrapper, the native SDKs and the docs can drift independently. Four more steps follow, starting with re-validating API enum names and helper method signatures.